**Q: I'm benchmarking Claude Opus 5 against Claude Opus 5.5 from Java with identical requests and no output config. Is that a like-for-like comparison?**

Not on effort, the setting that controls thinking depth. With nothing specified, Claude Opus 5 runs at `high`, while Claude Opus 5.5 runs at `medium`. Claude Opus 5.6 and Claude Sonnet 5.6 also default to `medium`. Your two sides therefore use different effort levels even though the request code matches.

To compare them at the same level, name it explicitly in both requests. The Java SDK nests effort inside `OutputConfig`, from `com.anthropic.models.messages`, and the request builder takes it through `.outputConfig(...)`:

```java
.outputConfig(OutputConfig.builder()
    .effort(OutputConfig.Effort.MEDIUM)
    .build())
```